Claude Opus 5.5, Claude Sonnet 5.5, Claude Fable 5.1 and Claude Haiku 5.5 share one rule in the Claude API: each returns a 400 error for a request that ends with an assistant message. That rules out prefill continuation on these four models. Prefill continuation is the technique of resending a cut-off response as a final assistant message so that Claude finishes it, and only the legacy Claude Haiku 4.5 accepts it. On the four current models, a truncated response is continued with a new user turn instead.